A brewery-supply wholesaler keeps Claude's cross-session notes as database rows. Its developer wonders how to tell one requested operation from another, and whether a friendlier success message would break anything.

With the Claude memory tool, the handler branches on the `command` field inside the `input` of each `tool_use` block:

```json
{
  "command": "create",
  "path": "/memories/suppliers.txt",
  "file_text": "Hop delivery arrives Thursdays\n"
}
```

Commands include `view`, `create`, `str_replace` and `insert`, and the client-side implementation must handle every memory command, leaving none out.

The reply wording is flexible. Anthropic's behaviors and return strings, such as `"File created successfully at: {path}"`, are recommendations. A model such as `claude-opus-5-6` reads whatever text the `tool_result` contains, so the application may return different strings when it needs to. Rejecting paths outside `/memories` remains required.